**Finding tool activity when the agent runs on your own machines**

A firmware company runs a build-fixing agent on Managed Agents with a self-hosted sandbox, so the agent's tools execute on company hardware. An engineer looks through the traces from the Claude API for those tool runs, finds none, and begins writing timing logs by hand.

The logs are unnecessary. In a self-hosted sandbox, the sandbox runs the tools, so the tool spans (OpenTelemetry records of individual operations) come from the Anthropic SDK and not from the API. The environment worker, the SDK component that runs the tools there, emits them in the Python, TypeScript, and Go SDKs. It produces one span per tool that it runs and one per request that it sends.

The worker collects these under a single `anthropic.environment.work` span for each work item. Setting up SDK tracing in the worker's process is what makes it emit them.